# Decision guide: should a Claude Cowork plugin use `~~` placeholders?

A `~~` placeholder is a generic tool reference, marked with two tilde characters, that shows a spot needing customization. A plugin meant for sharing outside a company can name a tool by category, such as "project tracker" instead of "Jira", and write `create an issue in ~~project tracker`. Anthropic's create-cowork-plugin skill sets out when Claude should use the pattern.

**The user says nothing about outside distribution.** Claude is told not to use the pattern or ask about it. This is the default.

**The user seems to want external distribution but has not said so.** Claude may mention that placeholders are an option. The skill says not to ask about it proactively with AskUserQuestion, which the skill otherwise uses for putting questions to the user.

**The user explicitly says that people outside their organization will use the plugin.** Only in this case does Claude introduce `~~` placeholders.

**Tool categories were used.** The plugin then needs a `CONNECTORS.md` file at its root. The file explains that `~~category` stands for whatever tool the user connects in that category, and it lists the placeholders in a table. The skill's template table reads:

| Category | Placeholder | Options |
| --- | --- | --- |
| Chat | `~~chat` | Slack, Microsoft Teams, Discord |
| Project tracker | `~~project tracker` | Linear, Asana, Jira |

In every branch, the skill's general rule on language still applies. Claude is to describe things plainly, in terms of what the plugin will do, and to leave out file paths, directory structures and schema fields unless the user asks.